A cyclist asked Claude Duet to buy a set of brake pads and approved the amount on his phone. The order still didn't go through, and he can't tell what he did wrong.

His approval doesn't guarantee a completed checkout. With Link, Stripe's digital wallet, a business may decline or block checkout even after the Spend Request (Link's request for permission to pay) has been approved. Some sites can also block Claude Duet from paying. When a site does that, he may need to finish the purchase himself.

The failed purchase may temporarily appear as pending on the funding method he selected, but the final charge is completed only if the merchant completes the purchase. Link Support handles an authorization that remains pending. Link is available only in Claude Duet, a research preview for Pro and Max plans in the US, with a US payment method.